Real user messages can drive an eval of a Claude app without their text being committed anywhere. What goes into version control is a list of IDs, and the eval runner looks up the actual inputs each time it executes, so sensitive content is never written to disk. The approach applies when production data holds PII that a repo cannot contain or is subject to a retention policy. In the `/claude-api build-eval` workflow, this is the option of storing only identifiers in the repo.